Vercel appears on the Claude Marketplace under the label "Agentic Infrastructure | Powered by Claude". Its listing presents the product with the line "Deploy AI agents, apps, and websites in seconds with security and governance." Three kinds of deployable work are named there: AI agents, apps, and websites. The listing pairs that claim of speed with two further properties, security and governance.